`parentSettingsBehavior: merge` affects whether the tool locks in `orgPluginSettings` hold up against Claude Code managed settings in Claude Desktop on 3P. `orgPluginSettings` is the key that locks tool permissions on the MCP servers that plugins provide. Without `parentSettingsBehavior: merge`, Claude Code managed settings usually win over it. The word "usually" is part of the rule, so the precedence is the common outcome rather than a guarantee in every case.